# Decision Guide: What to Do After a Demand Intake Is Saved

A lawyer who finishes a session with `demand-intake`, the pre-drafting skill for demand letters in the litigation-legal plugin of Anthropic's claude-for-legal repository, still has a choice to make. The skill directs Claude to end with a next-steps decision tree, meaning a list of options built per the `## Outputs` section of the plugin's CLAUDE.md file and tailored to the intake just completed. Claude presents the branches and the lawyer selects one.

**If the lawyer is ready for a letter,** the route is the separate `demand-draft` skill. The handoff message that `demand-intake` prescribes gives the command:

```
Intake saved. When ready: `/litigation-legal:demand-draft [slug]`
```

Here `[slug]` stands for the demand's identifier, which follows the pattern `[type]-[counterparty-short]-[yyyy-mm]`.

**If the lawyer concludes that no letter should go out,** the session has still reached a legitimate end. The skill takes no decision on sending. It recognizes that some intakes close with counsel choosing direct negotiation over a letter, counts that as a valid outcome, and states that "the intake record still has value."

**If neither fits yet,** the other default branches cover further paths. Besides "draft the X", the tree's five defaults include "escalate", "get more facts", "watch and wait" and "something else".

**If the defaults suit the matter poorly,** they can change. The skill treats the five branches as a place to begin, with no lock-in, and tells Claude to customize the options to what the skill has just produced.